`IMeetingService` is the Zoom Meeting SDK for Linux interface on which `Join(joinParam)` is called. The example in the Zoom plugin for Claude includes `meeting_service_interface.h` and creates both a meeting service and a setting service. It then registers a `MeetingServiceEventListener` with three callbacks, and calls `Join` only after the join parameters are prepared.

```cpp
#include "meeting_service_interface.h"

IMeetingService* m_pMeetingService;
ISettingService* m_pSettingService;

CreateMeetingService(&m_pMeetingService);
CreateSettingService(&m_pSettingService);

m_pMeetingService->SetEvent(
    new MeetingServiceEventListener(&onMeetingJoined, &onMeetingEnds, &onInMeeting)
);

// ... prepare joinParam ...
m_pMeetingService->Join(joinParam);
```